**Reviewer's checklist: sweeps with a FERPA or COPPA footprint**

Attorneys reviewing a sweep from the policy-monitor skill (privacy-legal plugin, Anthropic's claude-for-legal repository) can use these checks when `## Regulatory footprint`, the config's list of regimes in scope, includes FERPA or COPPA. A sweep compares saved outputs with published privacy commitments, and its findings are drafts for attorney review.

**Privacy Impact Assessments (PIAs)**
- [ ] The sweep extracted data categories, purposes, third parties and subprocessors, retention periods, user rights implications and processing conditions from each new PIA.
- [ ] Every extracted item that the current privacy policy commitments lack was flagged.

**FERPA, which the skill applies to a school or school service provider**
- [ ] Practice was compared with the annual directory-information / rights notice (34 C.F.R. § 99.37).
- [ ] Outputs implying new directory-information elements were flagged.
- [ ] New disclosure categories to service providers under the school-official exception were flagged.
- [ ] Changes implicating parental-consent flow-through were flagged.

**COPPA, which the skill applies to an operator of a service directed to children under 13**
- [ ] Practice was compared with both the direct notice to parents and the online notice (16 C.F.R. § 312.4).
- [ ] Outputs implying new third-party disclosures, or new data categories collected from children, were flagged.
- [ ] Any change to the verifiable-parental-consent mechanic was flagged.

**A footprint that omits a regime**
- [ ] Where student data surfaced under a footprint such as "GDPR / CCPA", the mismatch was raised before the sweep proceeded, as the skill instructs Claude to do. The same rule covers health (PHI) and financial (NPI) data categories.
- [ ] The user was asked whether the missing regime (GLBA, HIPAA, FERPA or COPPA) should be added and whether a sectoral notice is available.